**Adding event iteration relocates the parse error**

A TypeScript client starts out awaiting only the final message, then gains a loop over events to display progress. Its handler for unparseable tool JSON, placed around `await stream.finalMessage()`, no longer fires, because the rejection now occurs in `for await (const event of stream)`. Enclosing iteration and final read in one guard covers both styles. The cause is timing: for a tool using `eager_input_streaming` (no server validation), the Claude SDK materializes the input, and fails on it, at `content_block_stop`.